**Reading the compiler after upgrading `@anthropic-ai/sdk` to 1.0.0**

Version 1.0.0 of the Anthropic TypeScript SDK is the first to use Claude API version `2026-10-21`. It replaces the single `MessageParam` interface with a union: `UserMessageParam | AssistantMessageParam | SystemMessageParam`. The beta side follows the same pattern, with `BetaMessageParam` made of `BetaUserMessageParam`, `BetaAssistantMessageParam` and `BetaSystemMessageParam`. This split is a change of types: the requests that the SDK sends keep the same fields and values.

**Lines that stay quiet.** A literal that states its role type-checks as it always did, which is why most code needs no edit:

```typescript
const greeting: Anthropic.MessageParam = { role: "user", content: "Hello, Claude" };
```

**An error on an image in a system message.** The system type is narrower than the other two. Its `content` is a string or text blocks, with `tool_addition` and `tool_removal` blocks also allowed in `beta`. An image block there no longer compiles.

**An error on a spread.** Suppose a helper rewrites the content of whatever message it receives:

```typescript
const copy: Anthropic.MessageParam = { ...message, content: blocks };
```

Here `message` could be a system message, whose content is more restricted, so the helper has to look at `role` first:

```typescript
const copy: Anthropic.MessageParam =
  message.role === "system" ? message : { ...message, content: blocks };
```

**Related spots.** Code that handles any role needs the same `role` check before it adds content blocks, and, with beta types, before it reads `clear_at` or `output_config`.